A kiosk in a hardware store lets shoppers ask which screw or sealant suits a job. Its developer wants the server behind it to have the smallest ready-made level of access that still gets answers, and reasons that asking a question changes nothing, so read-only should do.

On Claude Models on Google Cloud (Anthropic managed), read-only is too little. Sending a prompt means calling this route:

```http
POST /v1/messages
```

That call requires the Google Cloud IAM permission `messages.create`. The predefined role `roles/claude.viewer` holds only `get` and `list` permissions, so it can't send messages, and a caller missing the permission receives HTTP 403. Both `roles/claude.user` and `roles/claude.admin` include `messages.create`, but Admin also adds organization-level permissions that a kiosk has no use for. The narrowest predefined fit is `roles/claude.user`, granted on the Google Cloud project.